**Q: Can a webhook tell me when an enforcement action is placed on a user profile, and when it's closed out?**

Yes. The Claude API's beta webhooks have a pair of event types for this: `user_profile.enforcement_action_opened` and `user_profile.enforcement_action_resolved`.

Both carry the same data fields. The `enforcement_action_id` field holds the ID of the enforcement action that was opened or resolved, in the form `enac_...`. The `user_profile_id` field names the user profile that the action is on. The remaining fields are `organization_id` and a deprecated `id`; there is no `workspace_id`.

```json
{
  "type": "user_profile.enforcement_action_opened",
  "enforcement_action_id": "enac_...",
  "organization_id": "...",
  "user_profile_id": "...",
  "id": "..."
}
```